**Q: I already have decks in Zoho Show. My understanding is that the Claude plugin can rework those too, and doesn't only make new ones. Correct?**

That is correct, going by the Zoho Show plugin's listing in the Claude marketplace. The listing names three kinds of work beyond building a deck from a description. The plugin can restructure existing decks, which concerns a presentation as a whole. It can refine individual slides. It can also take rough outlines and turn them into what the listing calls "polished, shareable presentations." The first of these applies directly to the decks you already have, and the last applies when all you have so far is a sketch of the content.